A company's head of risk is asked a blunt question by the chief executive: do AI coding agents make the firm's software safer or more exposed? Trend 8 of Anthropic's 2026 Agentic Coding Trends Report answers that both forces are at work. It says agentic coding is transforming security in two directions at once. On the defensive side, as models become more powerful and better aligned, building security into products becomes easier. On the offensive side, the same capabilities that help defenders are also capable of helping attackers scale their efforts. The trend's title states the pairing: "Agentic coding improves security defenses—but also offensive uses." An accurate reply to the chief executive, based on Anthropic's view, would include both directions.